`PreToolUse` is the Claude Agent SDK hook for gating tool calls. It serves as a tool-level guardrail, which guards what the agent does and not what the user sends. That makes it a different use case from input guardrails in the Python SDK, where the user's message is checked by a plain function before the loop or by a `UserPromptSubmit` hook.